**Q: I'm planning a city break and would love to sort out the flight and the hotel in one sitting. Can LetsFG sell them to me as a bundle?**

LetsFG doesn't bundle them. In the LetsFG plugin for Claude, flights and hotels are separate bookings and not a package. There is also a waiting period between the two: once you have booked one, the other can be booked 24 hours later. The order is open, so you could book the flight first and the hotel a day afterwards, or start with the hotel and add the flight once the 24 hours have passed. For a trip that needs both, allow for that gap.